**I lost track of which GitHub token I used to mount a repo in Claude Managed Agents. Can I read it back from the API?**

You can't. The `authorization_token` on a `github_repository` session resource is never echoed in API responses, so no call returns the value you sent. Keep your own record of which token you passed.

The field itself is required whenever you mount a repository, alongside `type` and `url`, and its value must be a GitHub Personal Access Token with access to that repository. If you'd like a running session to use a token you can identify, replace it with `client.beta.sessions.resources.update(resource_id, {session_id, authorization_token})` in the TypeScript SDK.